Raw PCM audio, raw video frames, live transcription, current speaker information and real-time notice of users entering or leaving can all reach a Zoom bot over one WebSocket. The matching event types are `audio`, `video`, `transcript`, `active_speaker_change`, `participant_joined` and `participant_left`. The partner-built Zoom plugin in anthropics/knowledge-work-plugins groups these six as RTMS events and marks them as distinct from webhook events, since their origin is the RTMS WebSocket.